# Code Review: Multi-Organization Login Policy for Claude Desktop

**Change under review:** an administrator on a Team plan wants Claude Desktop to accept logins from two organizations, on both Windows and macOS. The change sets `forceLoginOrgUUID`, the policy key that makes login fail for accounts outside the listed organizations. It is available to administrators on Team or Enterprise plans.

**Comment 1, Windows.** The rollout notes propose storing the two UUIDs as a multi-string registry value (REG_MULTI_SZ). Please don't use that type. Claude Desktop takes several organizations as a JSON array of UUIDs saved in a single string value. On Windows that means REG_SZ, with the JSON text as the data:

```powershell
New-ItemProperty -Path 'HKLM:\SOFTWARE\Policies\Claude' -Name forceLoginOrgUUID -PropertyType String -Value '["<uuid-1>","<uuid-2>"]' -Force
```

`-PropertyType String` produces the right type, and the outer single quotes wrap the whole array as one value.

**Comment 2, macOS.** The draft configuration profile lists only the first organization:

```xml
<key>forceLoginOrgUUID</key>
<string><uuid-1></string>
```

A single UUID accepts that one organization and pre-selects it at login, so members of the second would be turned away. Keep the string type and put the JSON text inside it:

```xml
<key>forceLoginOrgUUID</key>
<string>["<uuid-1>","<uuid-2>"]</string>
```

The profile must target the `com.anthropic.claudefordesktop` domain, which is where Claude Desktop reads its macOS preferences.

**Comment 3, behavior change.** With an array, any listed organization is accepted and none is pre-selected during login. Mention this in the rollout notes.